Price against durability is the kind of trade-off that earns a second product on one step of a shopping plan, because the customer gives something up whichever way they choose. Where no such cost exists on both sides, the step carries a single pick. Claude receives this one-pick-per-step rule from the `planning-goals` skill, which the shopping agent uses in Anthropic's GitHub repository anthropics/commerce-agents.